**Postponing the budget decision can cost the run**

A team sees its Claude Managed Agents session (beta) hit the budget and decides to deal with it later. Someone interrupts the session and sees no fresh `workflow_run.status_idle`; that is expected, as the dynamic workflow runs were already paused and the interrupt ends none of them. The delay itself is the hazard. A run's lifetime might keep passing while it is paused, and a run that outlives it ends with `result.error.type: "timeout_error"`.